Gabriel teaches programming on a projector that washes out colors, and Claude Code's text is hard to read from the back row. He wants to tune a palette and see each adjustment immediately, without relaunching between attempts.

Custom themes in `~/.claude/themes/` suit this. Claude Code reads that directory at session start, hot-reloads it when files change, and lists its themes in `/theme`. Each `.json` file there defines a custom color theme: a built-in `base` preset plus an `overrides` map of color tokens.

Gabriel can run `/theme` in a session to create one, or write the JSON himself. He selects it from the `/theme` list, which stores `custom:<slug>` as his theme preference. From then on he edits the file, saves it, and judges the result on the projector as the change reloads.